A market-research firm runs long research tasks for its clients in Claude Managed Agents sessions. The developer added the same client-identifying header that works on the firm's ordinary Messages API calls, but the session usage never shows up under any client. She spends a morning looking for a proxy that strips it.

The header is `anthropic-user-profile-id`, which carries the ID of a user profile, Anthropic's record for telling one end customer's traffic from another's. Claude Managed Agents sessions disregard that header, so what they consume isn't attributed to an end customer even when the header arrives intact. An organization that serves end customers through Managed Agents should contact its Anthropic account team. She should also avoid using the **Logs** page in the Claude Console to investigate, since it doesn't list Managed Agents requests.